Adaptive thinking, written `thinking: {type: "adaptive"}`, is the only thinking setting that Claude Opus 5.6, Claude Sonnet 5.6 and Claude Opus 5.5 accept in the Claude API. Sending `disabled` returns a 400 error, and so does sending `budget_tokens`. Leaving out `thinking` also yields adaptive thinking on these three models. In the Python SDK, the accepted argument is:

```python
thinking={"type": "adaptive"}
```